Farah's administrator put a `1` for an experimental Claude Code switch in the company-deployed configuration. Farah also exported a `1` in her terminal, yet the feature stays off.

The feature is Code Mode, controlled by `CLAUDE_CODE_EXPERIMENTAL_CODE_MODE`. It can be turned on from the shell, user settings, or a `--settings` file, and not from managed, project, or local settings. The administrator's `1` therefore doesn't enable it. When managed settings contain a `1`, Claude Code also ignores a `1` in the shell, so Farah sets her own in user settings, `~/.claude/settings.json`:

```json
{
  "env": {
    "CLAUDE_CODE_EXPERIMENTAL_CODE_MODE": "1"
  }
}
```

If Code Mode remains off, she looks for a `0`. A `0` in the shell, user settings, a `--settings` file, or managed settings keeps it off whatever is set elsewhere.